**Right now I fetch Claude usage one child organization at a time and merge the results by hand. Is there a way to get a single roll-up?**

There is, if you have Centralized Management. Create an API key at the parent organization level and give it the `read:analytics` scope. That key can read usage and cost across the parent's child organizations and return them in one report. The combined report comes through the Usage and Cost Analytics API, which is in beta, so make that the API you call. The conditions to check are that Centralized Management is in place, that the key has `read:analytics`, and that it was created at the parent level.